**Which organization can download the EFS eligibility list?**

*I thought any organization of ours could pull the eligibility list over the API. Our Enterprise Frontier Safeguards offering runs on Claude Models on Google Cloud (Anthropic managed). Which organization should make the call?*

A Claude Platform organization, and it has to meet two conditions: it's approved to offer Enterprise Frontier Safeguards (EFS), and it has accepted the EFS terms. From that organization, you download the eligibility list, which figures in onboarding customers, with the API. This is the route for companies offering EFS on Claude Models on Google Cloud (Anthropic managed) as well as on Claude Platform on AWS.

If you have no Claude Platform organization that meets both conditions, there's a second route: your Anthropic account team can send you the file.